One allow-list rule could cover everything the Claude Science desktop app ran as on a Mac: the browser-tab app, the own-window app, and the helper programs, whose signing identifiers included `com.anthropic.claudescience.helper`. To get that coverage, an admin wrote the rule against the Apple Team ID, `Q6L2SF6YDW`. The standalone desktop app has closed, and Claude Science is now in Claude.